At a construction-estimating firm, a developer has two wishes for the bid assistant. It should hand plumbing and electrical questions to specialist helpers, and it should carry labels for team and region, which he currently crams into its display name.

A Claude Managed Agents agent, the persisted configuration created at `POST /v1/agents`, has an optional object field for each wish. `multiagent` covers subagents, dynamic workflows and the advisor, so delegation to helpers is configured there. `metadata` stores arbitrary key-value pairs, which suits the labels and lets `name` stay human-readable:

```json
{
  "name": "Bid assistant",
  "model": "claude-opus-5-6",
  "metadata": {"team": "estimating", "region": "north"}
}
```

Both `multiagent` and `metadata` are top-level fields, since the API is flat and has no `agent:{}` wrapper. Either can be omitted, because only `name` and `model` are required.